Job seekers who can see their standing as candidates are able to spot gaps in their skills and connect with mentors to strengthen their qualifications. That kind of insight, together with job recommendations personalized to the individual, is what Anthropic's case study says talent receives from Braintrust, an AI recruiting platform powered by Claude.